Headers off, spans on: the Anthropic SDK supports that combination for OpenTelemetry tracing in all of its languages except C#. It suits an application in which another layer, such as HTTP client instrumentation, already writes the trace context and baggage headers, so the SDK has no need to send them. The SDK keeps producing its spans after the change. The option is called `propagation`, and a Python client turns it off like this:

```python
client = Anthropic(open_telemetry={"propagation": False})
```